**Q: If I switch off customer-managed encryption keys on a Claude user profile for Google Cloud, do my per-region key assignments stay set?**

They don't. In a request to the Claude API's beta endpoint Update Google-Managed Data Controls (`POST /v1/user_profiles/{user_profile_id}/providers/google/data_controls`), this body turns the customer-managed encryption key (CMEK) control off and removes the key of every region:

```json
{"cmek": {"type": "disabled"}}
```

The other option, `"type": "enabled"`, does two jobs: it turns the control on, and it changes the keys while the control is already on. At least one region must have a key whenever the control is on. If you only want the control to stay as it is, leave `cmek` out of the body.